**Q: I noticed the Zoom Phone endpoint for a user's SMS campaign opt statuses is listed under `/phone/user/`, singular, while the other user calls use `/phone/users/`. Am I reading that correctly?**

You are. In the Zoom Phone API reference of the partner-built Zoom plugin (anthropics/knowledge-work-plugins), the operation `getUserNumberCampaignOptStatus`, which lists a user's opt statuses of phone numbers, has this path:

```
GET /phone/user/{userId}/sms_campaigns/phone_numbers/opt_status
```

The endpoints under the Users tag, such as `GET /phone/users/{userId}`, and the user SMS session endpoints, such as `GET /phone/users/{userId}/sms/sessions`, use the plural `/phone/users/`. The reference states that its methods and paths are generated from the official Zoom API Hub `paths` object.